`top_p` is passed through to the model by the Claude API's OpenAI SDK compatibility layer. On Claude 4.7 and later models and Claude Mythos Preview, any value other than `0.99`, which is the default, returns a 400 error, so omit the field for those models. A request that sets both `temperature` and `top_p` returns a 400 error as well.